A researcher who wants to see a pile of papers as a debate, with camps, disagreements and gaps laid out visually, can get that picture from Claude without leaving the conversation. Claude reads the papers, sorts them into clusters according to their claims, draws tension lines wherever two camps conflict, and gives every cluster a panel on its blind spots. This is literature review mapping, drawn inline mid-conversation.